`--aws-sigv4 "aws:amz:$AWS_REGION:aws-external-anthropic"` is the curl option that signs the example request for the beta Delete Session endpoint on Claude Platform on AWS, using AWS SigV4. It works alongside `--user`, which passes the access key ID and secret access key, and the `x-amz-security-token` header, which passes the session token. The request permanently deletes a Managed Agents session.

```bash
curl https://aws-external-anthropic.$AWS_REGION.api.aws/v1/sessions/$SESSION_ID \
    -X DELETE \
    -H 'anthropic-version: 2026-10-21' \
    -H 'anthropic-beta: managed-agents-2026-04-01' \
    --aws-sigv4 "aws:amz:$AWS_REGION:aws-external-anthropic" \
    --user "$AWS_ACCESS_KEY_ID:$AWS_SECRET_ACCESS_KEY" \
    -H "x-amz-security-token: $AWS_SESSION_TOKEN" \
    -H "anthropic-workspace-id: $ANTHROPIC_AWS_WORKSPACE_ID"
```